Keeping, removing or replacing a setting are the three outcomes available per field when a Claude Managed Agents session departs from its agent's configuration. Leave the field out to keep what the referenced agent version has. Send `null` (lists also accept `[]`) to run without it. Send a value to substitute it completely. Removal always applies to `system` and `skills`; it is never allowed for `model`, and is conditional for `tools` and `mcp_servers`. These are the tri-state rules that govern the fields of `agent_with_overrides`.